**Briefing: the InfoTrack plugin for Claude**

InfoTrack is a plugin in the Claude marketplace for Australian legal, property and compliance searches. Its listing is at claude.com/marketplace/plugins/infotrack, and a user adds it by following the "Add to Claude" link on that page.

**What the listing claims.** The marketplace entry says the plugin lets a user access "Australia's leading legal, property, and compliance search platform through Claude." The word "leading" is the listing's own description of the platform.

**What it searches.** Searches through the InfoTrack plugin are performed in real time and run across official government and regulated registries. Four kinds of search are named: company records, property titles, bankruptcy checks and security interests. The listing follows these with "and more," so the four are examples and not a complete inventory.

**One search area in detail.** Bankruptcy checks have a matching group of three tools in the plugin's tool list:

- `bankruptcy_name_search`
- `bankruptcy_extract_record`
- `bankruptcy_mcp__get_bankruptcy_context`

All three names begin with the word `bankruptcy`, but they are built differently. Only the context tool carries the longer prefix `bankruptcy_mcp__`, which ends in a double underscore. The name search and the record extract tools use single underscores throughout, a detail that matters to anyone who has to write the identifiers exactly.